Briefs from the sales team reach Samuel, a product marketer at a logistics firm, half finished: no customer quote, a vague line on pricing, nothing about the launch date. His worry is that any drafts he requests will paper over those holes with made-up copy, and that he'll have to comb every paragraph to find it.

When he drafts on-brand content in Claude Cowork, he can ask Claude to flag what's missing. The recommended prompt ends with this instruction:

```
note anywhere the brief was thin so I know what to fill
```

That request turns missing inputs into an explicit list, instead of invented copy he would have to hunt down later. Samuel keeps the brief in the working folder that Claude reads from, sends the prompt, and takes the list of gaps back to sales.